**Using the `/` menu to check a custom `/ship` or `/steward`**

Typing `/` at the Claude Code prompt is the way to check whether your custom `/ship` or `/steward` command loaded. Run the check after you have turned off the built-in command of the same name and restarted Claude Code. Look for your command's description or its first line in what appears.